# Prompt Review: A Dark Mode Request for Claude Code

A teammate opened Claude Code and drafted this first prompt:

```
Add dark mode.
```

**Comment 1: the form is fine, but the detail is thin.** Claude Code takes prompts in natural language, the same way any AI assistant does, so plain English works. The aim, however, is to be as descriptive as possible, and three words leave out where the control goes, how much of the app is affected, and how colors should be chosen.

**Comment 2: a fuller version.**

```
My app needs a dark mode implemented across the entire app. Can you create a toggle switch on the header that allows a user to toggle between light mode and dark mode? I need you to find a good contrast color that works based on my existing light theme.
```

Here Claude learns that the change is app-wide, that a toggle switch belongs in the header, and that the contrast color should derive from the current light theme.

**Comment 3: send it in Plan Mode.** A feature like this is a multi-step implementation, which is where Plan Mode excels. In this mode Claude digs into the details of your goal before executing on any code. It also suits planning complex changes and doing a safe code review. To set it up, go to the project's root directory, run `claude`, and press Shift + Tab until "plan mode on" appears in the status bar. Then enter the revised prompt.

**Comment 4: expect a conversation.** In Plan Mode, Claude poses clarifying questions while it investigates. The result is a detailed plan that Claude is able to execute.